Evidence links, a human who decides mitigation, and verification against baseline together make up the safety property that Anthropic's On-Call Kit applies to each incident Claude investigates. Grading replayed past incidents under `eval/replay.md` is not the mechanism that upholds it. According to that same document, enforcement comes from the rules in the kit's CLAUDE.md file.